**`requests` and `total_tokens`: new metrics over the legacy usage report**

`requests`, a request count, is available on both endpoints of Claude's beta Usage and Cost Analytics API, and `total_tokens` is present on usage rows. The legacy Usage and Cost API offered no request counts. Code execution, which the legacy usage report left out, now shows up as usage rows whose `model` is `null`. On the cost endpoint, `requests` is `null` on every row when the request groups by `cost_type` or `token_type`.